# How to get a silent `$.audio.play` clip to sound in the Desktop app

These steps apply to a Claude Code mod that calls `$.audio.play` in a cloud session in the Desktop app's Code tab and produces no sound.

1. **Look at the title bar.** After the app has received a clip, the session's title bar gains a speaker button. A crossed-out speaker means sound is off. Select the button to turn sound on, and then trigger the clip once more.

2. **Give the window your attention.** A clip is skipped if it starts while the window lacks focus, or while a permission prompt or a question is waiting for an answer. Looping clips are the exception and are not skipped. Click inside the window or answer what is waiting, then trigger the clip again.

3. **See whether the call rejects.** Catch the error and hand its message to `$.ui.log`:

```js
try {
  // await your $.audio.play call here
} catch (error) {
  $.ui.log(error.message)
}
```

Fix whatever cause the message names. One message has a known remedy: when the text includes `the app that shows this session can't play the clip`, convert the audio to a PCM WAV file no larger than 1 MiB.

4. **Fall back to the general checks.** If the clip is still silent, or the speaker button never appears, treat the mod as one that does nothing. Run `claude plugin validate` on the mod's directory, as in `claude plugin validate ./first-mod`, and look for the line that Claude Code writes with the mod's name when it skips a hook or fails to load the code.